The comps-analysis skill in anthropics/financial-services lists optional industry metrics, to be added only if they are critical to the analysis, since most comps work fine with core metrics. Software/SaaS can add ARR (annual recurring revenue), Net Dollar Retention and Rule of 40. Financial Services can add ROE (return on equity), Net Interest Margin and Efficiency Ratio. E-commerce can add GMV (gross merchandise value), Take Rate and Active Buyers. Healthcare can add R&D/Revenue, Pipeline Value and Patent Timeline. Manufacturing can add Asset Turnover, Inventory Turns and Backlog.